The html-plan plugin lays out its plan as a tree of claims. At the top sits a Title, and three numbered levels lie beneath it. The Title and each level answer a different question, moving from "What is this?" at the Title down to "Where?" at level 3. When the tree is closed, it acts as the summary of the plan. The reader then opens it one level at a time.